# Code review: a Python summarizer for Access Transparency events

The function under review summarizes `anthropic_access` activities, which the Compliance API Activity Feed returns when Anthropic personnel view an organization's covered content. The input is one activity parsed from JSON.

```python
def summarize(event):
    return {
        "who": event["actor"]["email_address"],
        "when": event["created_at"],
        "conversation": event["resource_details"]["parent"],
        "workspace": event["workspace_uuid"],
        "profile": event["user_profile_id"],
    }
```

**`who` is always empty.** The `actor` is fixed at `{ "type": "anthropic_actor", "email_address": null }`, because individual employees are not disclosed. Report `accessor_department` (the team, such as `Safeguards`) and `reason_code` (an enum, such as `safety_review`).

**`when` uses the wrong timestamp.** `created_at` is the moment Anthropic recorded the event. The moment of access is `accessed_at`, which may precede the activity's appearance in your feed.

**`parent` can raise `KeyError`.** It is meant for a container such as a conversation ID, but today it is `null` or left out. Use `resource_details.id`, which may itself be null, and keep `resource_details.type`: its only current value is `message`, and more may be added.

**Two optional fields are indexed directly.** `workspace_uuid` exists only for access scoped to a workspace. It is also not a leaf field of the transparency log (beta), the signed record of events, so an inclusion proof does not cover it. `user_profile_id` (`uprof_...`) exists only for content created under a user profile.

```python
def summarize(event):
    resource = event["resource_details"]
    return {
        "id": event["id"],
        "team": event["accessor_department"],
        "reason": event["reason_code"],
        "when": event["accessed_at"],
        "resource_type": resource["type"],
        "resource_id": resource.get("id"),
        "organization": event["organization_id"],
        "workspace": event.get("workspace_uuid"),
        "profile": event.get("user_profile_id"),
    }
```

The revision adds the activity's unique `id` and the `org_...` owner. `organization_uuid` gives the same owner as a UUID, and `workspace_id` (string or null) is another workspace identifier.